**Microsoft Edge WebView2 Runtime and Claude for Outlook**

The Microsoft Edge WebView2 Runtime is what Outlook on Windows uses to show add-ins, including Claude for Outlook. At version 137 or earlier, Claude may not be able to search, read attachments, or change an open draft. By default the runtime updates itself, separately from Outlook and Microsoft 365 updates. An outdated runtime therefore suggests that your organization may manage its updates. Ask your IT administrator to bring it to the latest version, then restart Outlook.